**Q: Suppose a question scrolls past me during the legal-clinic setup and I never answer it. Does the profile get saved with a hole I don't know about?**

The instructions forbid that. The cold-start-interview skill of the legal-clinic plugin, in Anthropic's claude-for-legal repository, tells Claude never to write a practice profile (the clinic's configuration) with silent gaps. Before writing, Claude is to review the interview and list every question that was skipped or answered with a placeholder. Examples include ethical preconditions still open, practice areas without templates, supervision-flag triggers not set, and a handbook promised but not uploaded. Claude then asks whether you want to fill these now or leave them as placeholders, and waits. Each remaining placeholder is meant to be the supervising attorney's deliberate choice.